# The three permission policies in Claude Managed Agents

Claude Managed Agents, a beta feature that uses the beta header `managed-agents-2026-04-01`, governs tool use through permission policies. A permission policy controls which tool calls can run. Policies cover three kinds of tools: the agent toolset, MCP toolsets (the tools supplied by a connected MCP server), and custom tools, which your own application runs.

There are three policy types. Under `auto`, the server determines what happens to a call: it allows the call, denies it, or asks you. Under `always_ask`, every call waits until you approve it. Under `always_allow`, calls run with no check at all.

For most tools, `auto` is the recommended policy. On Anthropic-hosted Claude Managed Agents, the checks that `auto` performs aren't billed.

The recommended policy and the default policy are different things, and the default depends on the kind of tool. In the API, the agent toolset starts at `always_allow`, and so do custom tools. MCP toolsets start at `always_ask`. An agent that includes the agent toolset and one MCP toolset, with no policies set, therefore runs its agent toolset calls unchecked and holds each MCP call for approval.

Amazon Bedrock handles missing policies its own way. When a request on Bedrock sends an agent toolset or an MCP toolset with no permission policy, that toolset gets `auto`. Where `auto` isn't available, it gets `always_ask`.